**A handful of runaway questions seem to dominate our spend. Would showing the agent a clock help with the long tail?**

Anthropic's Humanity's Last Exam (HLE) results point that way for a single agent. With a sentence saying time matters and an elapsed-time clock such as `[elapsed 252s]`, a single Claude Opus 5.5 agent's average time fell 43% and its average cost fell 37%. The typical (median) question improved far less, by 14% in time and 9% in cost. The gap arose because the changes cut a few very long questions short. A team, meaning a lead agent able to start same-model helpers, behaved differently on HLE: its time on the typical question moved by 3% or less, and its score didn't change clearly.